**Q: How much material does one campaign from Cox Communications' marketing agent turn out, and where does it end up?**

One campaign run through CAMI, Cox's Content and Audience Mapping Intelligent assistant, can produce roughly 32 pieces. They span both marketing content and sales collateral, and all of them flow into Salesforce. The volume is 50-100 campaigns annually, and Cox's B2B marketing team runs its campaigns through the agent. These figures come from a Claude case study dated June 29, 2026, which also reports the effect: the personalized content began lifting conversion where the earlier broad approach had stalled, and it began getting campaigns to market faster.